Teams will be able to build on agents that already exist instead of beginning anew each time, thanks to shared technology, testing, and monitoring, according to a December 18, 2026 Anthropic article. Accountability for outcomes, controls, and oversight stays with people, not the agents. The arrangement covers two businesses using Claude-powered agents: the finance function at Morgan Stanley and Morgan Stanley Fund Services, whose professionals carry that responsibility.